`claude-2.1` belongs to the retired `claude-2.x` family, which together with `claude-instant-*` is what code written for Text Completions (the `/v1/complete` endpoint) usually pins. A Claude API request naming one of these models gets a 404, and the installed version of the `anthropic` Python SDK has no effect on that result. The call below uses the Messages method that 1.x expects and still fails, because only the method was updated.

```python
client.messages.create(
    model="claude-2.1",  # retired: 404 on SDK 0.x and 1.x
    max_tokens=256,
    messages=[{"role": "user", "content": "Why is the sky blue?"}],
)
```